Measurement is the first step in Anthropic's single-agent-loop-kit, which scores a system as it stands today and scores each later change on the same eval. In the kit's Tamberwick Home support-desk example, a Python script serves as the runner for evals. To see which options are available, give it `--help`. Its path within `examples/support-desk` is `evals/run_eval.py`.